# `traces.max_content_bytes` and its Console counterpart

`traces.max_content_bytes` sets how much content a Full content OpenTelemetry span from the Anthropic SDK can hold. Some languages spell it differently:

- TypeScript, Java, PHP: `traces.maxContentBytes`
- C#: `Traces.MaxContentBytes`
- Go: `option.WithOpenTelemetryTracesMaxContentBytes()`

Claude API destinations get their limit in the Claude Console. While adding the destination, set **Span content** to **Full content**, then open **Advanced** in the **Traces** section and set **Maximum content size in MB**.